To guess how big a conversation is, a board-game design assistant adds up the characters in every stored message. Since older turns began getting summarized, that guess has been far too high, and the developer hesitates to ask the API, worried that measuring a huge chat might set off another summary.

Claude's token counting endpoint, `/v1/messages/count_tokens`, settles both points. Threshold compaction (beta, header `compact-2026-01-12`) puts its summaries in `compaction` blocks, and the endpoint applies whichever of those blocks the prompt already contains. The result is the effective token count after previous compactions. Counting never triggers a new compaction.

Send the stored messages with their `compaction` blocks, the beta header and the `compact_20260112` edit in `context_management`. The response's `input_tokens` field reports the current count, which can replace the character-based estimate.